**Comparison: keep it, delegate it, or start a workflow run**

A coordinator in a Claude Managed Agents multiagent session (beta, `multiagent` type `multiagent_20261001`) has three ways to get a piece of work done. The examples below come from an agent that maintains a product knowledge base.

| Route | Suited to | Example |
|---|---|---|
| Coordinator does it | Small, single-step tasks | Fixing a typo in one heading |
| Subagent thread | Parallel research across sources, or heavy reading that would crowd the coordinator's context | Summarizing four long vendor manuals |
| Dynamic workflow run | Reviewing hundreds of documents, cross-checking many sources, repeating one step across many items | Checking 300 articles for an outdated product name |

The first row exists because delegation has a fixed price. Each hand-off costs a round-trip, and the subagent has to be briefed again because it sees none of the coordinator's conversation. Writing the brief for a typo takes longer than correcting it.

Dynamic workflows are on by default for this type and are recommended for every team. They are off only when `workflows` is `{"type": "disabled"}`, which is the choice when the user has ruled workflows out or asked to keep the agent's cost down. With workflows on, give the session a budget.

The coordinator picks the route, so the rules belong in its `system` prompt: what to hand off and to whom, how many subagents run at once, what it keeps, what is too small to delegate, and which tasks start a run.

```python
system = (
    "Send each vendor manual to a Manual reader, up to four at once. "
    "Make single-line edits yourself; they are too small to delegate. "
    "Keep the final wording of articles for yourself. "
    "When the same check applies to hundreds of articles, start a workflow run."
)
```